**ROUGE and BLEU: two columns, same measurement?**

*Both scores compare Claude's summary with a reference, so I was going to drop one as a duplicate. Fair?*

They share an input but emphasize different things. ROUGE measures overlap between the generated summary and an expert-created reference summary. It focuses primarily on recall, which makes it useful for content coverage: how much of the reference shows up in Claude's version.

BLEU was originally developed for machine translation and can be adapted for summarization. It measures the precision of n-gram matches (matching runs of consecutive words) between the generated summary and the references. A higher BLEU score indicates that Claude's summary uses phrases and terminology similar to the reference.

For legal summaries, read ROUGE for coverage and BLEU for similarity of phrasing and terms.